**Exercise: find the bug in four tool search fragments**

Each fragment comes from a Claude API integration that uses tool search, where tools marked `defer_loading: true` load only when discovered. Name the fault before reading the answer.

**A.** Every other tool in this request is deferred too.

```json
{"type": "tool_search_tool_regex_20251119", "name": "tool_search_tool_regex", "defer_loading": true}
```

*Answer:* All tools are now deferred, which returns a 400 error. Delete `defer_loading` from the search tool, leaving only `type` and `name`.

**B.** After a built-in search, a Python loop collects the IDs it will answer with `tool_result` blocks.

```python
ids = [b["id"] for b in content if b["type"] in ("tool_use", "server_tool_use")]
```

*Answer:* `server_tool_use` blocks carry `srvtoolu_...` IDs, and the API rejects a request that answers one. Only the discovered tool's `tool_use` call gets a `tool_result`, sent in a user message.

**C.** A developer's own semantic search tool replies to Claude's call.

```json
{"type": "tool_search_tool_result", "tool_use_id": "toolu_your_tool_id",
 "content": {"type": "tool_search_tool_search_result",
             "tool_references": [{"type": "tool_reference", "tool_name": "book_room"}]}}
```

*Answer:* This is the server-side format that Anthropic's built-in search uses internally. A custom search tool returns a standard `tool_result`:

```json
{"type": "tool_result", "tool_use_id": "toolu_your_tool_id",
 "content": [{"type": "tool_reference", "tool_name": "book_room"}]}
```

**D.** The corrected reply from C is sent, but the request's `tools` parameter lists only the custom search tool.

*Answer:* `book_room` has no definition for the API to expand. Every tool a custom search references must appear in the top-level `tools` parameter, normally with `defer_loading: true`.